**Claude's default wrapping of structured data**

Claude tends to surround structured data with extra material, according to the Claude Academy course "Claude with Google Cloud's Vertex AI". Asked for JSON, Python code or a bulleted list, Claude often adds explanatory text and places the content inside markdown code fences, the triple-backtick lines that mark a code block. The course calls this helpfulness usually great, but it becomes a problem when an application needs the raw data and nothing else.